**`/status` for troubleshooting an ignored Claude Code setting**

`/status` shows which settings files Claude Code loaded, making it the first step when a value you set has no effect. The cause then falls into one of three groups:

- Something else sets the same key: a higher-level file, `--settings`, a managed source, a flag or environment variable, or a security key keeping its strict value.
- The file you used can't set that value.
- The file didn't load because of invalid JSON or a rejected value.